**I assume two RBAC groups can't share a name, so the Anthropic Terraform provider will reject a duplicate. Right?**

That assumption is mistaken. On the `anthropic_beta_rbac_group` resource in the Anthropic Terraform provider, `name` is a String holding the name of the RBAC Group, and the provider's reference describes it as "Not uniqueness-enforced." A name that is already in use by another group is therefore not ruled out by a uniqueness check.

The `name` argument is also the single required argument of the resource. Each group has its own read-only `id` attribute as well, which holds the ID of the RBAC Group. The provider is in public beta, so its behavior may change.